**Which tools let Claude look up its tasks in the TypeScript Agent SDK, and what happens if it asks for an ID that doesn't exist?**

Two tools read tasks. `TaskGet` takes a `taskId` and returns the full details of that one task; for an ID that isn't found, the result is `null`. `TaskList` takes no fields and returns a snapshot of every task in the current list.

```typescript
type TaskGetInput = {
  taskId: string;
};

type TaskListInput = {};
```

Both belong to the four Task tools, which `CLAUDE_CODE_ENABLE_TASKS=0` swaps for `TodoWrite`. As of SDK v0.3.268 (Claude Code v2.1.268), they are present by default only on Claude Opus 4.7, Claude Sonnet 4.6, Claude Haiku 4.5 and earlier models, and you opt in for any other model.